**Does a script need to authenticate to post to the Claude Code inbox socket?**

*My script posts to its own session's socket fine on macOS, but on native Windows the connection just closes. Why?*

Windows needs an auth line. Claude Code exports a token for the session's inbox socket (where cross-session messages arrive) in the `CLAUDE_CODE_MESSAGING_TOKEN` environment variable. Send this as the very first line of the connection, replacing `<token>` with that variable's value:

```json
{"type":"auth","token":"<token>"}
```

On macOS and Linux, WSL 2 included, the line is optional, which explains why your script worked without it. Native Windows requires it: when a connection's first line isn't a valid auth line, Claude Code closes that connection and delivers nothing sent on it.